Marisol is building an assistant that browses a recipe site, and her test page has the ingredient list well below the first screen. She needs to know what a request to move down the page looks like.

The browser toolset in the Claude Messages API has a `scroll` tool that scrolls at a viewport position. Its input object, `BrowserScrollInput`, takes a `scroll_direction`, which is one of `"up"`, `"down"`, `"left"` or `"right"`. It also takes a `target`, and that target must be a coordinate target (`BrowserCoordinateTarget`), meaning a point in the viewport given as `x` and `y` pixels. An element reference does not qualify.

An input that moves down from a point in the middle of her page looks like this:

```json
{
  "scroll_direction": "down",
  "target": { "type": "coordinate", "x": 640, "y": 400 }
}
```